Which constructor option takes a bearer token for Claude on Amazon Bedrock's `bedrock-runtime` endpoint? In Anthropic's TypeScript package `@anthropic-ai/bedrock-sdk` the token, which stands in for AWS credentials, goes in `apiKey`. The Python SDK equivalent is `AnthropicBedrock(api_key="your-bearer-token", aws_region="us-west-2")`.

```typescript
import AnthropicBedrock from "@anthropic-ai/bedrock-sdk";

const client = new AnthropicBedrock({
  apiKey: "your-bearer-token",
  awsRegion: "us-west-2"
});

const message = await client.messages.create({
  model: "us.anthropic.claude-opus-4-6-v1",
  max_tokens: 1024,
  messages: [{ role: "user", content: "Hello!" }]
});
console.log(message);
```

Claude Opus 4.6 and other models numbered 4.6 or lower can return a 400 error for API version `2026-10-21` on Bedrock. Stay on `@anthropic-ai/bedrock-sdk@0`, or `"anthropic[bedrock]<2"` in Python.